**How to install Claude Desktop on Ubuntu or Debian**

Claude Desktop, the desktop app for Claude, is in beta on Linux. It runs on Ubuntu 22.04 LTS or later and Debian 12 (bookworm) or later, on x64 or arm64. Installing from Anthropic's apt repository is highly recommended, because new versions then arrive with your normal package updates.

1. Open a terminal. Download the signing key, register the repository, and install the package:

```
sudo curl -fsSLo /usr/share/keyrings/claude-desktop-archive-keyring.asc https://downloads.claude.ai/claude-desktop/key.asc
echo "deb [signed-by=/usr/share/keyrings/claude-desktop-archive-keyring.asc] https://downloads.claude.ai/claude-desktop/apt/stable stable main" | sudo tee /etc/apt/sources.list.d/claude-desktop.list
sudo apt update && sudo apt install claude-desktop
```

2. Optionally, check the signing key before you trust it:

```
gpg --show-keys /usr/share/keyrings/claude-desktop-archive-keyring.asc
```

The fingerprint in the output should match `31DD DE24 DDFA B679 F42D 7BD2 BAA9 29FF 1A7E CACE`.

3. Start Claude from your applications menu, or type `claude-desktop` in a terminal, and sign in.

4. Keep it current yourself. The Linux app has no self-update, so new versions come through:

```
sudo apt update && sudo apt upgrade
```

**If apt installation isn't possible**, download the .deb file for your architecture (x64 or arm64) and install it from the folder where you saved it:

```
sudo apt install ~/Downloads/claude-desktop_amd64.deb
```

Launch and sign in the same way. A machine installed from the downloaded .deb is not enrolled in regular package updates, so set up the apt repository with the commands in step 1 when you can.